**Q: Reviewer rejected my eval script because it builds its own request to Claude. It matches production today, line for line. What's the harm?**

**A:** Your reviewer is right. A Claude call rebuilt inside the eval script diverges from what production does, and it does so silently: no error tells you the two have separated. If someone edits the production prompt or adds a tool, your copy keeps producing scores for behavior the app no longer has, so the eval measures the wrong thing. Reimplementing the app is a known failure mode. The eval runner, the code that executes each test input, must invoke the application's actual entry point instead.